Centralized Management keys, created on the API keys page of admin.claude.com under **Identity and access**, work across all organizations under a parent organization. Their rules apply when the Claude Admin API key you are replacing reads other organizations too. Two conditions must hold: the parent organization is enrolled in Centralized Management, and it includes a Claude Enterprise organization. If either is missing, create a key in each organization.